**An edited history draws a 400 from Claude Opus 5.5**

After your code changes an earlier message, a Claude Opus 5.5 request in `"error"` mode fails with a 400; Claude Sonnet 5.5 does the same. Choosing `"drop_block"` for `prefix_mismatch_behavior` turns the failure into a drop with reason `prefix_binding_mismatch`, and leaving the field unset yields a `thinking_mismatch_allowed` entry. These outcomes were seen on 2026-09-23 (Claude Opus 5.5) and 2026-09-29 (Claude Sonnet 5.5). Behind all three is the preserved-thinking prefix check also run by Claude Fable 5.1, which verifies that nothing before a replayed `thinking` block was altered.